A museum's cataloguing agent cleans up object records with shell scripts, and its curators want it to read artist biographies from one reference site. The developer keeps the agent's network tightly closed and adds that single site to the permitted list, thinking of it as a reading permission only.

The change grants more than that. In Claude Managed Agents, an environment with `limited` networking applies its `allowed_hosts` list both to the sandbox and to the `web_search` and `web_fetch` tools, even though those tools run on Anthropic's servers. A host added to `allowed_hosts` so that a web tool can reach it is also open to the sandbox itself.

Under `limited` networking the entry is still required, because `web_fetch` returns an error result for a URL on an unmatched host. Before adding the site, the developer should decide whether the sandbox, where the scripts run, may reach it as well.